**Q: Our token bill on Claude Sonnet 5 is bigger than we'd like. I see there are medium and low effort settings. How do I choose between those two?**

They serve different needs. The effort parameter trades Claude's intelligence against token spend, and both levels sit below the Claude Sonnet 5 default of `high`.

Choose `medium` for cost-sensitive use cases, where you need to reduce token usage and accept some trade-off in intelligence. Since your concern is the bill, that level matches your situation.

Reserve `low` for short, scoped tasks and for latency-sensitive workloads that are not intelligence-sensitive. On moderately complex tasks, Claude Sonnet 5 at `low` carries some risk of under-thinking, so keep that level for work where speed matters and deep reasoning does not.